**Measuring changes to an agent: four workshop examples**

An eval is a repeatable test that scores what a model or agent produces. Several of Anthropic's Code with Claude workshops, collected in the GitHub repository anthropics/cwc-workshops, use evals to decide whether a change helped, and each applies them to a different kind of change.

Prompt changes are the subject of *Eval-Driven Agent Development* (`eval-driven-agent-development/`). A Managed Agent that generates PPTX slide decks is iterated through six variants: naive, visual, typography, palette, density and QA-loop. Each variant is scored on a 10-task suite. The grader has two layers, one computing programmatic metrics from the `.pptx` XML and the other using LLM-as-judge, a language model acting as grader, on the rendered slides.

Structural changes appear in *Compose Multi-Agent Systems with Skills and MCP* (`agent-decomposition/`). It begins with an inventory agent that has a 400-line prompt and breaks it into skills, code execution and callable_agents on Claude Managed Agents. Evals verify each step of the decomposition.

Model and parameter choices are covered by *Picking the Right Model* (`rightmodel/`). A Claude Code skill audits the eval suite itself and sweeps it across models and inference parameters, namely extended thinking and effort, looking for the best quality-per-dollar and quality-per-second configuration.

Configuration changes under time pressure come up in *Agent Battle* (`agent-battle/`), a competition in which a Claude Managed Agent drives a game bot. Its `--eval` option runs a fast decision-probe loop, so a competitor can test a configuration change in about 30 seconds before committing to a 5-minute run.